A university's IT administrator is filling in a change request so that a research department can use Claude through the desktop program and the website. The form wants exact hostnames for the proxy rules, and "Anthropic's servers" will not get past the reviewer.

For the Claude Desktop app and claude.ai, the request should name the Anthropic CDN hosts, the content delivery servers from which these apps load their application code and user content. Two entries belong on it:

```text
assets-proxy.anthropic.com
*.claudeusercontent.com
```

The second entry is a wildcard covering the origins that serve artifacts in Claude Desktop and claude.ai. These two are among the CDN hosts the apps rely on, and they come in addition to `claude.ai` itself and to the hosts that the standalone Claude Code CLI requires.